The sandbox values files of both releases, old and new, take the settings for a Kubernetes dispatcher's new proxy or address in self-hosted Claude Managed Agents. Extra upgrade work normally changes settings only in the new release's files, so this step in an upgrade from 0.16.0 or earlier is an exception. Apply the settings with the running release's chart, and resolve any `.spec.replicas` conflict that appears. The dispatcher, which manages sandboxes, stays stopped until they apply.